A provider relations associate gets a call from a clinic asking when it can expect word on a request. The assessment is done, so he asks a colleague how long the last step takes and what it produces.

His plan uses the Prior Authorization Review Skill from the anthropics/healthcare GitHub repository, and the last step is Subskill 2, Decision & Notification. The skill lists it as taking 1-2 minutes. It has two outputs: `waypoints/decision.json`, the file that holds the final decision, and a provider notification letter, saved as `outputs/notification_letter.txt`.

The stage depends on `waypoints/assessment.json`, written by Subskill 1, Intake & Assessment. The 1-2 minutes is the skill's listed duration for the stage, and its README requires appropriate professionals to review and confirm any AI-generated recommendation before it becomes a final decision.